**Before and after: revising one tool-use eval case in three drafts**

The aim is a case that tests whether an agent built on the Claude API can look up a company's founding year with a search tool and record it in a file.

**Draft 1.** "Find the founding year of [a world-famous company] and save it."

Two faults appear. The subject is a real, named entity, so the model might answer from parametric memory (knowledge it already holds) without using the tool. To test whether the model can do the work, the subject has to be obscure or synthetic enough that recall is insufficient. The draft is also under-specified: the grader expects a certain filename, and the prompt omits it.

**Draft 2.** The author invents a company, lists each query to run and each result to open, and, to add difficulty, calls the founding year "the annum of corporate inception."

The synthetic subject fixes the memory problem, but the prompt has swung to the opposite failure. It is over-specified, a step-by-step recipe with no decision left to the model. The ornate wording adds the wrong kind of difficulty, because an obscurely phrased case scores the ability to decipher the prompt.

**Draft 3.** "Find the year in which Tellmark Fixtures was founded and write it to `answer.txt` as four digits."

The company is synthetic and exists only in the test data. The required output, filename and format are stated, and the method is left to the agent. The wording is plain, so any difficulty has to come from the problem itself.